**Send file content** is part of the beta file checks in Inference hooks for Claude Enterprise. It adds the whole file to file frames, the verdict requests about files, where the upload route can send it, and that whole file can include parts the app doesn't show. The switch is off by default and can be turned on only while **Check files** is on. Enable it only if the AI security server needs the file's bytes and accepts request bodies up to 64 MiB, or lower **Largest file size (MB)** so that file frames fit.